HIPAA-enabled organizations can have Claude answer without reasoning first on `/v1/messages`, using a model that allows it, because turning off thinking is HIPAA eligible. It also qualifies for zero data retention, subject to the restrictions on Covered Models. Thinking titles fall outside HIPAA eligibility, and the Messages API answers with a 400 error when a request from such an organization includes one particular beta header, `thinking-display-titles-2026-12-01`.